Drone surveyors brief a flight-planning assistant, fly for about 45 minutes, land, and ask the next question. Each request repeats a large site file, and the developer is weighing three ways to avoid paying for it afresh after each flight.

All three are prompt caching settings on the Claude API. Anthropic measured them with 45-minute pauses on a 5-issue triage session, in USD:

| Setting | Claude Fable 5.2 | Claude Fable 5.1 |
| --- | --- | --- |
| 1-hour cache | $0.53 | $0.59 |
| 5-minute cache with keep-alive | $0.65 | $0.71 |
| Plain 5-minute cache | $1.43 | $1.68 |

Keep-alive means resending the unchanged prefix with `max_tokens: 0` every 4 minutes. Its row leaves out the sessions that lost keep-alive requests. The 1-hour cache was the cheapest setting on both models, so it suits the gap between flights.